**Which blocks manual stripping removes**

Manual stripping is the remedy for the Claude API's preserved-thinking 400 in three situations: `prefix_mismatch_behavior: "drop_block"` cannot be sent, thinking is off, or a secret, personal data or injected text was removed, since `"drop_block"` leaves that thinking in the stored history. Delete the block named in the error and every `thinking` and `redacted_thinking` block after it, and keep them out of later requests. One exception widens the scope: if the history has `role: "system"` messages or two consecutive messages of the same role, strip all such blocks.